**Our team built design systems at claude.ai/design. They show up in Settings with a "Standalone" tag, so Claude is already using them in my chats, isn't it?**

Not yet. The Standalone tag in Settings > Design systems marks design systems from standalone Claude Design (claude.ai/design) that haven't been migrated, and Claude can't use them in conversations until they are. You don't have to rebuild them, because they can be migrated into Claude. Migration starts from the Artifacts page, one person does it for the whole organization, and the originals don't change. The standalone version is closing. Design systems in Claude are in beta on Pro, Max, Ultra, Team and Enterprise plans and aren't available on the Free plan.